Fax.Plus, a cloud-based fax plugin for Claude, makes two claims about itself in its Claude marketplace listing. The first concerns its users: the listing calls it "Trusted by healthcare, legal, and financial teams in 180+ countries." The second concerns what it does, stating that Fax.Plus "handles compliant document transmission without a fax machine." Both statements are the listing's own description of the product.